An equity research analyst who wants to refresh a company's financial model with new data has a dedicated slash command for the job in Anthropic's anthropics/financial-services repository on GitHub. The command expects a company ticker, as its argument hint signals:

```
argument-hint: "[company ticker]"
```

Its one-line description reads "Update a financial model with new data". That command is `model-update`, part of the equity-research vertical plugin (the repository's bundle of skills, commands and connectors for that line of work), and it lives at `plugins/vertical-plugins/equity-research/commands/model-update.md`.